The eval-audit-and-sweep skill from Anthropic's anthropics/cwc-workshops repository is a two-phase playbook for getting trustworthy cost-quality numbers out of an existing LLM eval. Phase 1 audits the eval for common reliability issues. Phase 2 wraps the eval in a sweep over models and parameters and produces a recommendation. Because the two phases are independent, a user can request only the audit, only the sweep, or both.